**Time limit after Claude ends its turn**

The time limit for awaiting async tool results after an `end_turn` response is one that the application chooses for itself. It applies on the Claude API when Claude has finished its turn but custom tool calls answered with `"status": "running"` have not yet produced results. The value should exceed the time that the slowest tool takes. When it passes, the application ends the calls.